The Contributor Ladder of the Model Context Protocol (MCP) project describes contributor roles, but it leaves two topics to other documents. Authority between the roles is defined in the project's Governance document. The group-level roles, which are WG Member, WG Lead and IG Facilitator (WG stands for Working Group and IG for Interest Group), are defined in the Working Groups and Interest Groups document.